`phone:update:call_recording` and `phone:delete:call_recording` are the Zoom Phone granular OAuth scopes for changing and removing call recordings. In the Zoom plugin's `granular-scopes.md` reference (anthropics/knowledge-work-plugins), the update scope serves two endpoints, "Update Auto Delete Field" and "Update Recording Status". The delete scope serves "Delete a call recording". Both scopes are listed in three forms: without a suffix, ending in `:admin` and ending in `:master`.